**A remote session that ended after an account switch**

Noor freelances for two clients and has a separate Claude account for each. She left a Claude Code session on her studio computer reachable from claude.ai/code, then signed that computer in to the second client's account. Later the remote connection was gone.

She was using Remote Control, the Claude Code feature that makes a computer's sessions available remotely. Claude Code 2.1.340 (December 8, 2026) changed Remote Control to stop when the computer signs in to a different account, so her account switch ended it.

The same release made a second change, specific to the desktop app: there, Remote Control starts without earlier messages that belong to another account. If Noor starts it in the desktop app under the second account, messages from the first account are left out.